A graduate student in agronomy has cloned the anthropics/claude-cookbooks repository to learn how to have Claude draw on a collection of crop research. Opening the relevant folder, he wonders which item to open first and where the sample material and tests are kept.

The folder is `capabilities/retrieval_augmented_generation/`, home of the "Retrieval Augmented Generation with Claude" guide. Retrieval Augmented Generation (RAG) is the technique the guide uses to add domain-specific knowledge to Claude. Its README lists three items:

```
capabilities/retrieval_augmented_generation/
  guide.ipynb
  data/
  evaluation/
```

`guide.ipynb` is the main tutorial notebook, so the student begins there. The `data/` directory holds data files for examples and testing. The `evaluation/` directory contains the evaluation scripts, which use Promptfoo, and its own `evaluation/README.md` gives the evaluation instructions.